**Exit status 1 with or without JSON**

A script dispatching a Claude Code session to a self-hosted environment can see exit status 1 in two forms. If `{"ok":false,"error":"..."}` was printed, session creation failed. If no JSON appeared, an earlier problem, for example a missing prompt or cloud sessions being unavailable to the organization, was reported on stderr. Success yields a single line like `{"ok":true,"session_id":"session_...","title":"...","url":"...","pool_id":"..."}`. These results come from:

```bash
claude -p "<prompt>" --environment <environment-id> --output-format json
```

The `--environment` flag needs v2.1.224 or newer, and self-hosted environments are a public beta for Team and Enterprise plans.